**Q: After I add a destination in the Claude Console, what actually lands in my observability tool?**

Every agent turn, every model call, and every tool use arrives there as a standard OpenTelemetry trace. The trace data includes latency, tokens, and IDs. Adding the destination in the Claude Console is the step that starts this delivery to your observability tool. The behavior is part of agent observability on the Claude Platform, which Anthropic announced on October 14, 2026, when OpenTelemetry traces were available in public beta.